Widening a task and its token budget between turns takes two lines with the beta tool runner in Claude's Ruby SDK. Outside an `each_message` or `each_streaming` block, even replacing `runner.params[:messages]` doesn't count as taking over the history; inside one, it does. The extra user message goes in as a splat argument, never wrapped in an array, through `runner.feed_messages`, and the new limit is set in place by `runner.params.update`.

```ruby
runner.feed_messages({role: "user", content: "Also check Boston."})
runner.params.update(max_tokens: 2048)
runner.run_until_finished
```